**I'm new to Claude Code and thinking about signing up for the virtual workshop. Will I come away with anything I can use at work, or just notes?**

Anthropic frames the takeaway of the Virtual Claude Code Workshop as "tooling, not a pile of notes." Attendees leave the 90-minute session, which Anthropic presents with Tenex, holding two things: a `CLAUDE.md` file and a Claude Code skill that they wrote themselves. This tooling is checked into git by the time the workshop ends. The intent is that you can drop it into your own repository afterwards; Anthropic describes it as "ready to drop into your own repo Monday morning."